With several subagents waiting at once in a Claude Managed Agents (beta) session, how does each answer find its recipient? The client does not address a thread, and it does not return the `session_thread_id` that came with the cross-posted request on the primary thread. It identifies the call, and the server does the routing. An approval decision goes in `user.tool_confirmation` with `tool_use_id`; a custom tool's output goes in `user.custom_tool_result` with `custom_tool_use_id`.